The initiating-coverage skill in Anthropic's anthropics/financial-services repository gives Task 1 (Company Research) a separate source list for private companies. It draws on the company website and blog, on press releases and media coverage, on LinkedIn for management bios, and on Crunchbase or PitchBook for funding history. SEC filings appear in the guide as a source for public companies.